**Q: A teammate lost the value of one of our Compliance API keys. I noticed the organization settings response has an `api_keys` list, so can we copy the secret back out of there?**

You can't, because key secret values are never included. The `api_keys` array in the Get effective organization settings response (`GET /v1/compliance/organizations/{organization_id}/settings`) only describes the keys. Each entry has `id`, `created_at`, `created_by_id`, `is_active`, `name`, `scopes` (an array of strings), `expires_at` and `type`, which is `"compliance_api_key"`:

```json
{
  "id": "id",
  "created_at": "2019-12-27T18:11:19.117Z",
  "created_by_id": "created_by_id",
  "is_active": true,
  "name": "name",
  "scopes": [
    "string"
  ],
  "expires_at": "2019-12-27T18:11:19.117Z",
  "type": "compliance_api_key"
}
```

The array covers the Compliance API keys configured for the organization hierarchy, ordered by creation time ascending.